**Creating a Claude Managed Agents session failed with `request_too_large`, yet a bigger payload went through fine on Messages. What's going on?**

The two endpoints have different ceilings. On the first-party Claude API, a 413 `request_too_large` error means that the request was larger than the maximum request size of the endpoint it was sent to. Messages and Token Counting each accept up to 128 MB. The Sessions, Agents, and Environments endpoints, which are the beta APIs for Claude Managed Agents, accept up to 32 MB. A 60 MB request therefore fits within the limit of `POST /v1/messages` but is rejected by `POST /v1/sessions`. Bring the request under 32 MB for those three endpoints. These figures apply to the first-party API, and cloud platforms have limits of their own.